Rather than break a real build to see whether failure alerts reach Claude, a release manager wants to fake one. His setup is a Claude Code webhook channel (research preview): an MCP server named `webhook` that listens on local port 8788 and forwards each POST body into the session. With the session running under `--dangerously-load-development-channels server:webhook`, he opens a separate terminal and sends:

```bash
curl -X POST localhost:8788 -d "build failed on main: https://ci.example.com/run/1234"
```

Claude's context receives the payload wrapped in a tag:

```text
<channel source="webhook" path="/" method="POST">
build failed on main: https://ci.example.com/run/1234
</channel>
```

He won't see that raw tag on screen. The terminal shows a one-line summary instead: `← webhook: build failed on main: https://ci.example.com/run/1234`. If his server uses another port, that number replaces 8788 in the command.